The gap-surfacer status report in Anthropic's regulatory-legal plugin (claude-for-legal repository) ends with a warning headed "Verify citations before relying on them." It says the tracker's regulation citations were AI-generated upstream, by the reg-feed-watcher and policy-diff skills, and have not been checked against a primary source. It adds that such citations are sometimes fabricated, misquoted or stale. Before closing or risk-accepting a gap, or citing one in an attestation, board report or regulator response, the user should confirm the rule against Westlaw, the firm's research platform or the issuing authority's website.